At month end, Tomás has to record sales for a hair salon with two branches, and he does not want any entry reaching the ledger that he has not read.

With the Numbers Game – Square plugin, he can ask Claude to book the month's sales. The result is a summary journal for each Square location, so each branch has its own entry. A journal covers card and cash takings, gift cards, tips, sales tax, refunds and discounts. Every category goes to the income account that the accounting firm chose. On review, the plugin's marketplace listing says: "Claude shows the journal first and posts only the journal you were shown." Tomás therefore reads the journal for each branch before posting, and according to the listing, that same journal is what lands in the salon's QuickBooks Online or Xero books.